**Q: Can Claude pull up a meeting transcript through my Outlook.com account?**

No. When Claude's Microsoft 365 connector is signed in with a personal Microsoft account, its `read_resource` tool has three kinds of content that it can't read: meeting transcripts, Teams content, and SharePoint sites or pages. An Outlook.com address counts as a personal account, as do Hotmail, Live, and MSN addresses, so a transcript is out of reach for that tool on this connection. The personal account option is offered on Claude's Free, Pro, Max, and Ultra plans, and the `read_resource` restriction holds on each of them.